Before the showroom opens, a car dealership's sales chat sends a throwaway request to load its long inventory instructions. The developer spent an hour composing a realistic customer question for it and attached the cache marker to that question.

On the Claude API this call is a prompt cache pre-warm, a `max_tokens: 0` request that writes the cache without generating output. It carries a placeholder user message, and the wording is unimportant: any non-whitespace string works, since the API reads it during prefill (input processing) and never answers it.

The marker is the real mistake. `cache_control` must stay off the placeholder and go on the last block shared with real requests, here the system prompt:

```json
"system": [
  {"type": "text", "text": "<inventory instructions>", "cache_control": {"type": "ephemeral"}}
],
"messages": [{"role": "user", "content": "warmup"}]
```